Anthropic's signing key for the Claude Desktop apt repository, used to install the Claude desktop app on Linux (beta), is downloaded with this command:

```bash
sudo curl -fsSLo /usr/share/keyrings/claude-desktop-archive-keyring.asc https://downloads.claude.ai/claude-desktop/key.asc
```

Success produces no output, and failure produces a `curl:` error. If the key ends up missing or wrong, a later `apt update` fails with `NO_PUBKEY BAA929FF1A7ECACE`, so the key should be confirmed before continuing.